A practice group leader asks his assistant to find community skills on a topic and report where each one comes from. The results layout of the registry-browser skill, in the Legal Builder Hub plugin from Anthropic's claude-for-legal repository, already carries that detail. It opens by stating how many skills were found across how many registries, then lists the matches:

```markdown
## Search: "[query]"

**Found [N] skills across [M] registries:**

### [skill-name]
**From:** [registry name]
**Description:** [from frontmatter]
[View full SKILL.md] [Install]
```

Each entry gives the skill's name, its source registry, and the description taken from the frontmatter at the top of its SKILL.md file. The assistant can copy the "From" line into her report. Two options follow every match: [View full SKILL.md] and [Install].